Mei builds the dashboard where support staff read the results of Zoom diagnostic tests. Her code picks values out of each test report by name, and a colleague is about to move the app to a newer library release. She wants to know which of her lookups could stop matching.

The Probe SDK versioning and compatibility reference in the partner-built Zoom plugin, part of Anthropic's knowledge-work-plugins repository, warns that field names in the Zoom Probe SDK report object drift. It gives two pairs: `basicInfo` vs `basicInfoEntries`, and `supportedFeatures` vs `featureEntries`. Those are the names Mei should search her code for. The plugin's safe upgrade checklist covers this risk with one item: "Validate report schema adapter and downstream consumers." For Mei that means checking the layer that maps the report's fields and then everything that reads from it, her dashboard included.